**Default installation settings for organization plugin marketplaces**

The Plugins API, part of the Claude API, lets an organization choose how the Plugins in one of its own plugin marketplaces are installed across the organization. The method for this is Update Plugin Marketplace, called as `POST /v1/organizations/plugin_marketplaces/{marketplace_id}`. Its job is to set the marketplace's default installation setting.

A default works as a fallback. Each Plugin in the marketplace either has an installation setting of its own or does not, and every Plugin that does not takes the marketplace default as its organization-wide setting. The rule covers future contents too: a Plugin added to the marketplace after the call also receives the default if it has no setting of its own.

The default travels in the request body as `default_installation_preference`, whose type is `BetaPluginInstallationPreference`. Four values are allowed:

- `required`
- `auto_install`
- `available`
- `not_available`

An administrator should know before the first call that the step cannot be fully reversed. After a marketplace has a default, later requests can switch it to another of the four values, but the default cannot be removed.

Access depends on the kind of organization. Only Claude Enterprise organizations can use the Plugins API, and therefore this method. Claude Platform (Claude Console) organizations cannot use it, and neither can organizations that have HIPAA readiness enabled.